**A 409 that was never retried by the Python client**

A 409 Conflict is on the list of statuses that the Anthropic Python SDK retries by default, yet a particular 409 from the Claude API can go without a second attempt. The status code is not the first thing the SDK consults. A response can state directly whether a retry should happen, and that statement outranks the status in both directions, for and against retrying. It arrives as `true` or `false` in the `x-should-retry` response header.